Anyone with a Google account can get a genuine Google token, and the developer of a climbing gym's route-planning assistant has just realized that this includes strangers. Staff use those accounts to reach the gym's server, which is on release 0.17.0 of self-hosted Claude Managed Agents.

Google, like GitHub Actions, is an identity provider with one `issuer_url` for all its customers. People outside your organization can obtain valid tokens from such a provider, so your `roles` entries are the only thing that keeps them out.

When upgrading from 0.17.0 or earlier, change that provider's issuer entry to follow the rules under "Providers that other organizations share" in the documentation. The new release refuses to start with some unsafe entries, but it doesn't detect them all, so the developer reviews each entry by hand.